**How does my request hook tell the self-hosted Agent Proxy to allow or deny? I printed "denied" to stdout and the client never saw it.**

The hook, the executable named `request`, answers with its exit code. Exit 0 passes: Anthropic then checks the request as it would without a hook, and the hook doesn't need to read standard input to the end. Exit 2 blocks: the session receives a 403 whose body is what the hook wrote on standard error, or an empty body if it wrote nothing there.

On exit 0 or 2, the self-hosted Agent Proxy ignores standard output, so send the message to standard error:

```sh
echo "denied" >&2 || exit 1
exit 2
```